# Migration note: moving an escalating agent to a Claude model that runs the prefix check

Some agents on the Claude API start a session cheaply and escalate later by raising effort and adding a tool. At the top level of the request, both changes invalidate the prompt cache. This note covers what to revisit when such an agent moves to Claude Opus 5.5 or Claude Fable 5.2.

**What held on an earlier model.** Anthropic ran long issue-triage sessions on an earlier model that doesn't run the prefix check. The sessions went from low to default effort and added one tool. Compaction, which stops a loop from carrying its full history forward, set the cheapest moment:

| When both changes were made | Cost per session |
| --- | --- |
| Mid-session | $0.95 USD |
| On the request that triggered compaction | $0.92 USD |
| On the first request after compaction | $0.75 USD |

The triggering request saved little because it still held the whole conversation and wrote it to the cache once more. Accuracy differences were within run-to-run noise.

**What carries over.** A natural break, such as the first request after a compaction, remains the recommended time for cache-invalidating changes.

**What does not.** On models that run the prefix check, editing the system prompt or `tools` can return a 400 error at that same break. In Anthropic's test on Claude Opus 5.5 and Claude Fable 5.2, requests that made these edits while sending earlier thinking blocks back were rejected, even when they came first after a compaction at a token threshold.

**What to change.** Leave `tools` as it was and add the new tool in a message, using the beta feature for adding, removing or turning off tools. Send instruction changes in `messages` too, where your platform supports it.